**Q: New to this. My Anthropic Terraform config has two provider blocks, one for org stuff and one for Managed Agents. If a resource doesn't say which one it wants, whose login does it run under on my laptop?**

Any resource with no `provider` line falls to the default block, meaning the one without an alias. On the Claude API, when you run Terraform at a terminal, that block picks up the active `ant` CLI profile. Each `ant auth login` makes its own profile active, so after an admin login you need to switch to a workspace login:

```bash
ant profile activate default
```

When no profile called `default` exists yet, create it by signing in:

```bash
ant auth login --profile default
```

An exported `ANTHROPIC_API_KEY` wins over a login, so unset it first.